The Archera connector for Claude can report on the health of a cloud commitment portfolio, one cloud at a time, for AWS, Azure and Google Cloud. A health check covers the savings rate, coverage, utilization and expiring commitments. It also includes prioritized next actions for the portfolio. Users ask for this in plain language rather than through a dashboard.